A landscaping contractor has a supplier agreement in Word and wants suggested edits marked on it. So far he has been copying paragraphs into Claude one at a time and pasting the answers back.

He can upload the document itself. Claude works with uploaded .xlsx, .pptx, .docx, or .pdf files within a contained environment, where it creates slides, performs analyses, and adds suggested edits such as contract redlines. To use these capabilities he needs to give Claude access to external data sources, which he does by toggling "Allow limited network access" on when prompted.

In Chat, Claude creates a new version of the uploaded file rather than editing the original in place, so the redlines arrive in that new version. When Claude is done, he can download the file or open it in Drive.